Oleg, a release engineer, opens Claude Code in his terminal before every merge and types roughly the same request to look over the changes. He would rather have his build pipeline trigger that work, with nobody sitting at a keyboard.

The Agent SDK fits this goal. It is the way to run Claude Code programmatically, meaning from code rather than by typing into a session, and it serves CI/CD and automation. CI/CD refers to the automated pipelines that build, test and deploy software, which is where Oleg wants the review to happen.

His next step is to move the recurring request out of his manual routine and into a program that runs Claude Code through the Agent SDK, then have the pipeline call that program.